**Comparison: operating hours scopes and queue scopes in Zoom Contact Center**

Business hours and closure APIs appear under more than one classic OAuth scope (a named permission an app requests) in Zoom Contact Center. The table follows the classic scopes reference bundled with the Zoom plugin for Claude.

| API | Operating hours scope | Queue scope |
|---|---|---|
| List or get business hours | `contact_center_operating_hours:read:admin` | `contact_center_queue:read:admin` |
| List closures, get a closure set | `contact_center_operating_hours:read:admin` | `contact_center_queue:read:admin` |
| Create business hours or a closure set | `contact_center_operating_hours:write:admin` | `contact_center_queue:write:admin` |
| Update or delete business hours or a closure set | `contact_center_operating_hours:write:admin` | Not listed |

The queue scopes reach much further than hours. On the read side, `contact_center_queue:read:admin` lists and gets queues; lists queue agents, supervisors, templates, dispositions and disposition sets; gets a queue's operating hours and inbox access queues; and lists a queue's scheduled callbacks availability.

On the write side, `contact_center_queue:write:admin` creates, updates and deletes queues, including batch creation with a template and batch deletion. It assigns and unassigns agents, supervisors, teams, dispositions and disposition sets, updates a queue's operating hours and interrupt settings, assigns and removes inbox access queues, and schedules a callback on a queue.

A third resource touches hours from another direction. The APIs that list the business hours' flows and the closures' flows sit under `contact_center_flow:read:admin`, "View all contact center flow information", alongside listing, getting and exporting flows, listing entry points and listing a flow's entry points.